Priyanka is writing typed models for a tool that imports her company's Claude project upload records. One field has been empty in all her samples, and she needs its possible values before she can declare its type.

The records are `claude_project_file_uploaded` activities from the Claude Compliance API feed, `GET /v1/compliance/activities`, each noting that a file was uploaded to a Claude project. The field is `inference_hooks_not_checked_reason`. It is optional, and when present it holds one of these:

- `"circuit_breaker_tripped"`
- `"failed_open"`
- `"unspecified"`
- null

Her model therefore needs three strings plus the null and absent cases. On the related `claude_project_document_uploaded` activity, the field of the same name says why a document was stored with no verdict from the Inference hooks endpoint, and its absence does not prove that a check ran.